To get Anthropic's data-room review agent running against Box and Google Drive, a team exports an API key and the two MCP URLs, then calls the deploy script with the slug `diligence-grid`:

```bash
export ANTHROPIC_API_KEY=sk-ant-...
export BOX_MCP_URL=...
export GDRIVE_MCP_URL=...
../../scripts/deploy-managed-agent.sh diligence-grid
```

Two further variables can be added but are not required. A team using iManage exports `IMANAGE_MCP_URL` and must also set that toolset's default to enabled. A team that wants clause-structure QA on the normalizer pass exports `DEFINELY_MCP_URL`. These steps come from the cookbook's README in anthropics/claude-for-legal.